A market research startup wants its agent to tag thousands of survey answers by running a script that calls Claude. The quick route is to hand the agent the team's key. The same agent must get confirmation before it emails results to clients.

In Claude Managed Agents (beta, header `managed-agents-2026-04-01`), async tools let the agent call tools from scripts, and a script can act with any credential that its calls can use. If those calls can use a Developer API key or a Claude API access token, the script can confirm its own call. The confirmation on the email step would then no longer depend on a person.

The startup should not give the agent a Developer API key or a Claude API access token at all. The same caution covers a self-hosted worker's AWS or Google Cloud credentials, which also let a script confirm its own call.